Different practice areas need different intake questions, and in Anthropic's legal-clinic plugin a law school clinic's own template comes first. Claude is directed to the template for the routed area in the plugin's configuration file, `~/.claude/plugins/config/claude-for-legal/legal-clinic/CLAUDE.md`. Built-in defaults exist for immigration, housing, family and consumer matters, all four finishing with a timeline urgency item, but they apply only when the clinic has supplied nothing for that area. This arrangement is Step 2 in the workflow of the `/legal-clinic:client-intake` skill.